The Message Batches API gives each batch up to 24 hours, and many batches need less. Batch size, current demand and your request volume all shape the actual time, and a batch can expire without completing. Extended output, the beta that allows 300,000 output tokens per request with the `output-300k-2026-03-24` header, makes this window more important: generating one response of that length can take over an hour, so such batches should be planned with the 24 hours in mind.